Deleting a plugin marketplace's configuration entry removes the marketplace from Claude Desktop on 3P: on the next sync, Claude Desktop unregisters it and uninstalls its plugins. In Claude Desktop 19.28495.1 or later, an administrator can also withdraw one plugin by taking it out of `marketplace.json`, the marketplace's catalog file. Once a device fetches the new file, sessions in the Claude tab stop loading the plugin, and they load it again when it is listed again. A plugin that was taken out earlier stops loading when the device updates to that version.